**Q: What are my choices for which parts of a conversation the Claude apps gateway tags for a Bedrock guardrail?**

The `input_tagging` key in a Bedrock upstream's `guardrail` block decides where the gateway adds the input tags that some Amazon Bedrock filters depend on. It takes one of four values:

| Value | Where text is tagged |
| - | - |
| `last_message` | The `user` messages since Claude's last reply |
| `user_messages` | `user` messages |
| `all_messages` | `user` and `assistant` messages |
| `all_messages_and_system` | The system prompt and every message, including mid-conversation system messages |

Use the same value on every `bedrock` upstream, or the gateway refuses to start. The key requires Claude Code v2.1.316 or later on the gateway server. Try your choice on a test gateway first, because Bedrock's documentation says filters stop evaluating untagged content once a request carries tags.